A cloud backup company uses Claude in Slack during incidents, through an on-call setup. A developer wants the central rotation job to take over the monitoring key used there, just as it already handles the keys for the sales and support channels.

This key may have to stay out of the job. Keys like it are credentials in a Claude Tag Bundle, which holds secrets so that Claude can work with outside services. The Claude Tag API (beta, Claude Enterprise organizations only) can't change every Bundle. Some are changed only in claude.ai, and the Bundle that an on-call setup attaches is among them. If the monitoring key lives in that Bundle, a person makes the change in claude.ai, and the automated job covers the Bundles that the API is able to change.